Thinking titles, a beta Claude Messages API feature, suit an application that streams responses, whose users wait with no text while Claude thinks, and that wants a status line during the reasoning rather than the reasoning itself. Two alternatives cover other needs. A summary of the thinking is the choice when the interface should show the reasoning. Progress updates are the choice when only the notes between tool calls should appear.